`allowed_user_ids` is a list you keep in your SIEM (security information and event management) system, holding the `user_id` values of people who manage Security posture attestations. Anthropic's sample allowlist rule uses it to alert when someone else records, changes, saves again, or clears an attestation, as seen in Compliance API Activity Feed activities:

```sql
type == "org_security_control_attestation_updated"
AND actor.type != "system_actor"
AND NOT (actor.type == "user_actor" AND actor.user_id IN allowed_user_ids)
```

Any actor other than a listed `user_actor` or a `system_actor` fires the rule.